**Custom Audio in a Zoom Video SDK Session on Windows**

A virtual microphone is a piece of software that supplies a session's outgoing audio from a source the program chooses. The Zoom plugin in Anthropic's knowledge-work-plugins GitHub repository, kept under `partner-built/zoom-plugin`, covers this technique in a Windows Video SDK example titled "Send Raw Audio". The example supplies complete C++ code and names `VSDK_sendRawAudio`, in Zoom's videosdk-windows-rawdata-sample GitHub repository, as the official sample.

Four use cases are given for injecting audio this way: a virtual microphone carrying custom content, text-to-speech output, playback of pre-recorded audio, and a pipeline for audio effects or processing.

All four share one path. Audio starts at a source, which can be a file, a text-to-speech (TTS) engine or generated sound. It is put into PCM form at 16 bits and 32000 Hz. The flow then passes through `IZoomVideoSDKVirtualAudioMic::onMicInitialize()` and on to `IZoomVideoSDKAudioSender::send()`. After that last step, participants hear the custom audio.

The PCM stage has fixed requirements:

| Property | Value |
|---|---|
| Format | PCM (uncompressed) |
| Sample Rate | 32000 Hz (required) |
| Bit Depth | 16-bit signed |
| Channels | Mono (1) |
| Byte Order | Little-endian |

Of these five properties, the example singles out the sample rate, noting: "The SDK requires exactly 32000 Hz sample rate." A recording or a synthesized voice at any other rate does not meet that requirement.